**Putting the current time in my system prompt is harmless for caching, right? It's only a few characters.**

Those few characters are enough to break it. Prompt caching on the Claude API is a prefix match: any byte change in the prefix invalidates everything after it. This Python system prompt differs on every call:

```python
system = f"Now: {datetime.now()}. You are an expert on this large document..."
```

A change like this is called a silent invalidator, and its symptom is `response.usage.cache_read_input_tokens` staying at zero across repeated requests whose prefix you believe is identical. When you see that zero, check the typical culprits: `datetime.now()` or a UUID in the system prompt, unsorted `json.dumps()` output, and a tool set that varies from one request to the next.